`default_config.permission_policy` on an `mcp_toolset` entry sets the permission policy for an MCP server's tools in Claude Managed Agents (beta). Its coverage includes tools that the server adds later. With this Python entry, current and future tools of the server named `github` wait for your approval on each call:

```python
{
    "type": "mcp_toolset",
    "mcp_server_name": "github",
    "default_config": {"permission_policy": {"type": "always_ask"}},
}
```